Suppose a person builds a workflow for applying brand guidelines to presentations and uploads it to Claude, and a colleague then can't find it. The explanation is that uploading and sharing are separate actions, and coworkers see nothing until the person who uploaded the workflow shares it. This visibility rule covers custom Skills, the user-created folders of instructions, scripts, and resources that Claude loads for specialized tasks.